**Q: Closed the dialog without copying the secret during Inference hooks setup in claude.ai. Where do I view it again?**

You can't view it again. The webhook signing secret is generated the first time you save an Inference hooks endpoint for your Claude Enterprise organization, and it is revealed once. After that it can't be retrieved, only rotated, so rotation is your way forward.

The secret matters because your AI security server, which returns the allow or deny verdicts, uses it to verify the signature on every request it receives. That includes the request sent by **Test connection**. During initial setup, copy the secret and store it securely before clicking **Next**.